**Per-agent directories in an `ant apply` repository**

A per-agent directory is an alternative to keeping one folder for each resource kind. The Anthropic CLI's `ant apply` (2.18.0 or later) accepts a Claude Managed Agents agent with its environment, vault and deployment files beside it. The vault file must declare `type: vault`. A file named for its kind alone, such as `agent.md` or `environment.yaml`, takes the directory's name.

```
agents/<agent-name>/agent.md
agents/<agent-name>/environment.yaml
agents/<agent-name>/vault.yaml            # type: vault
agents/<agent-name>/deployment-<name>.yaml
```